**Draft review: the first two sections of a nonprofit's Claude AI use policy**

An admin at a nonprofit with an organization Claude account (Team or Enterprise) submitted this opening for comment:

> **Purpose.** This policy restricts AI use.
> **Rules.** Staff may not use Claude for the following twenty activities. Other uses may be allowed on request.

**Comment 1: purpose.** Purpose is the first of six decisions the admin works through with the policy's signer, and each one becomes a short section. It should say why the organization uses AI, in terms of time returned to staff. Claude Academy's example, for the fictional Riverbend Community Services, opens: "Riverbend uses AI tools to give staff time back for the work only people can do."

**Comment 2: structure.** The second section needs three categories: what is encouraged, what needs a conversation first, and what is off-limits. Fill them using answers from the anonymous staff check-in run before drafting.

**Comment 3: order and length.** Put the encouraged uses first and cut the not-permitted list down. A long list of limits reads as a warning, and staff then stop using the ask-first route.

**Comment 4: missing examples.** Name the everyday work you want done in the organization's Claude account. The Riverbend example lists drafting and editing (grant proposals and reports, donor appeals and acknowledgements, newsletters, board memos, job postings) along with summarizing and analyzing (meeting notes, survey results, research and policy scans).

**Comment 5: standing rules.** Encouraged work still carries two conditions in the example. A person reviews anything before it goes outside the organization, and staff omit names and identifiers when the task doesn't need them.